Matching a request to the right package depends on a short line that is present from startup. Take `pdf-processing - Extract text and tables from PDF files, fill forms, merge documents. Use when working with PDF files or when the user mentions PDFs, forms, or document extraction.` Its first sentence lists capabilities, and its second gives the occasions for use. A model that supports the feature, `claude-sonnet-5-5` for instance, gets this line in its system prompt. It is the name and description of an Agent Skill.